Halfway through a cleanup run, a site reliability engineer's script lost its network connection. He cannot tell which service accounts were already taken out of a project workspace, so he starts writing a log file to avoid repeating any removals.

That bookkeeping is unnecessary. Remove Workspace From Service Account in the Claude API's beta organization API is idempotent: repeating the request is safe, and it returns 200 even when the membership was already removed. He can rerun the whole list against `DELETE /v1/organizations/service_accounts/{service_account_id}/workspaces/{workspace_id}` with his `org:admin` OAuth access token (Admin API keys are not accepted).

Two cases still deserve attention. An archived workspace returns 400. A request against a service account's implicit default-workspace membership also returns 200, yet it changes nothing and the membership persists.